**Q: We're a small firm in Georgia and fuel paperwork keeps landing on my desk. A colleague told me Claude can accept or turn down those petroleum invoices through Waybill.ge. Is that right?**

Your colleague is right. The Waybill.ge plugin in the Claude marketplace lets users view petroleum special invoices, and it lets them confirm or reject the ones they receive. Note how the two abilities are scoped: viewing applies to petroleum special invoices generally, while confirming or rejecting applies to those that your company has received. You would ask Claude in plain language to show the invoices and then tell it which received ones to confirm and which to reject. Waybill.ge lists this separately from its handling of RS.GE e-waybills and e-invoices, which it can issue and track.